Nadia keeps Claude Code open in three terminals and an IDE window, all on Amazon Bedrock with the same AWS profile. When her credentials expire she expects four sign-ins at once, yet only one starts while the other windows pause.

Claude Code coordinates `awsAuthRefresh`, the setting that names a command such as `aws sso login` to refresh the `.aws` directory. When the credential check fails at the same time in several processes that use the same command and credentials, one process runs the command and the rest wait for that run instead of starting their own.

The wait has a limit: a process that has waited 60 seconds with a request pending runs the command itself. If Nadia prefers no coordination, she turns it off by setting `CLAUDE_CODE_DISABLE_AUTH_REFRESH_LOCK` to `1`.